**A teammate says the whole Anthropic Java SDK needs Java 17 once MCP is involved. Another says Java 8 is fine. Who's right?**

Each has part of it. The base SDK, `anthropic-java`, supports Java 8. The client-side MCP helpers, which convert between Model Context Protocol (MCP) types and Claude API types when you manage your own MCP client connection, live in a separate artifact, `anthropic-java-mcp`, and that artifact requires Java 17 or later. A project that uses the helpers therefore needs Java 17 or later.

The helper artifact is an addition, so keep the base dependency next to it. In Gradle:

```kotlin
implementation("com.anthropic:anthropic-java:3.27.0")
implementation("com.anthropic:anthropic-java-mcp:3.27.0")
```

Maven takes the same two dependencies, with group ID `com.anthropic`, artifact IDs `anthropic-java` and `anthropic-java-mcp`, and version `3.27.0`.